Some developers prefer to do their own JSON parsing of the input that Claude sends to a tool, for example by unmarshaling it into a map. With the Anthropic Go SDK, this is a matter of the handler's second parameter, which normally has the type of the tool's input struct.

```go
handler := func(ctx context.Context, input json.RawMessage) (anthropic.BetaToolResultBlockParamContentUnion, error) {
	var data map[string]any
	json.Unmarshal(input, &data)
	// ...
}

rawTool, err := toolrunner.NewBetaToolFromBytes("process_data", "Process raw JSON data", schemaBytes, handler)
```

The variable `schemaBytes` is the tool's JSON schema as bytes. The two input types that leave parsing to the handler are `json.RawMessage`, used here, and `[]byte`.